**When `bubblewrap` won't start although user namespaces are allowed**

A Linux machine being prepared for the Claude Desktop Code session sandbox may allow user namespaces and still refuse to start `bubblewrap` for certain logins. If such a login is mapped to a confined user like `staff_u` or `user_u`, the cause can be SELinux. In that case the sandbox's second package, `socat`, should be left uninstalled, because with both packages present every sandboxed shell command fails for a user who can't start `bubblewrap`.